An insurance-quote chatbot team puts its trace collector behind a new load balancer. Exports begin to break, with a different message each time the configuration changes.

These messages come from the Claude API's OpenTelemetry deliveries to a *destination*, the team's registered OTLP endpoint. They appear on hovering over **Failing** in the Claude Console's **Delivery** column. Three of them describe network-level trouble:

- **TLS failure** indicates a TLS problem, for example with the endpoint's certificate.
- **Timeout** means the endpoint didn't respond in time. It must finish the TLS handshake within 5 seconds and send response headers within 5 seconds, and each delivery times out after 10 seconds in total.
- **Connection failure** means the API couldn't connect to the endpoint.

The team checks the certificate for the first error, response speed for the second, and reachability over HTTPS on port 443 for the third.